While browsing the Model Context Protocol (MCP) Discord, a community volunteer named Wen finds a discussion group whose channel has been silent for a long time. Newcomers still post questions there that nobody answers, and Wen wants to know who can wind it down.

For an Interest Group, MCP's discussion-oriented group type, SEP-2149 (MCP Group Governance and Charter Template, Final, created 2025-01-15) gives that power to Core Maintainers or Lead Maintainers. They may retire an Interest Group that is no longer active or no longer needed, so they are the people for Wen to tell. The outcome is the same for a retired Interest Group and a retired Working Group: the documentation is archived and the channels are marked inactive. SEP-2149 documents the process as accepted, and changes after finalization are not included.